**Status of the Files API on self-hosted Claude Managed Agents**

The Files API is a preview feature on a self-hosted Claude Managed Agents server, and it starts out switched off. It stays off until the operator provides a file store, the place where the contents of files are kept. A file store takes one of two forms: a bucket, or a directory when the servers run on one host.